Searching the catalog of Cloud Data Governance and Catalog (CDGC) is possible for an AI agent in two styles, natural language queries and structured keyword queries, through one plugin in the Claude marketplace. That plugin's listing adds that agents can pull comprehensive asset metadata and understand how data assets relate to one another. The MCP server described this way is Informatica Catalog Discovery.